**Where Managed Agents keep credentials for sessions**

When an agent built on the Claude API's Managed Agents beta needs credentials while a session runs, those credentials are held in a vault. The object type to look for in the API is `BetaManagedAgentsVault`. Vaults are a beta feature, and Anthropic's example request for updating one sends the header `anthropic-beta: managed-agents-2026-04-01` to a path that begins with `/v1/vaults/`.